**Q: I keep getting slightly different "too long" messages in Claude Code. Are these network or server problems?**

They are neither. Claude Code classes them as request errors, a category separate from network errors and server errors. The two basic forms are `Prompt is too long` and `Input is too long for requested model`.

You may also meet these variants, several of which mention compaction:

- `Prompt is too long · automatic compaction failed:`
- `Prompt is too long · the provider said:`
- `Prompt is too long · compacted`
- `Compacted, but the messages alone are still`
- `Compacted, but nothing more can be compacted`

All of them belong to the same request error group, whether they appear in the CLI, the Desktop app or a cloud session.